Token fields appear on a refusal from a Claude API request that uses `fallbacks`, and the refusal can return a fallback credit token. You can't send such a token on a request that also has `fallbacks`, though. The fields are present because the betas that enable server-side fallback, the retry of a refused request on another model, double as fallback credit betas. Any `server-side-fallback` beta outside that pair makes `fallbacks` fail with a 400 error. The pair is `server-side-fallback-2026-06-01` and `server-side-fallback-2026-07-01`.